# Which request form downloads an eligibility list file on your platform?

The beta Download Eligibility List endpoint fetches the file of one eligibility list version, and only platforms approved by Anthropic can call it. The host and the authentication depend on where you reach Claude. The ending `/v1/user_profiles/eligibility_lists/$ELIGIBILITY_LIST_ID/content` and the beta value stay the same.

**If you call the Claude API directly,** send your API key as a bearer token to `api.anthropic.com`:

```bash
curl https://api.anthropic.com/v1/user_profiles/eligibility_lists/$ELIGIBILITY_LIST_ID/content \
    -H 'anthropic-version: 2026-10-21' \
    -H 'anthropic-beta: platform-efs-attestation-2026-11-05' \
    -H "Authorization: Bearer $ANTHROPIC_API_KEY"
```

**If you use Claude Platform on AWS,** address the regional host and let curl sign the request with SigV4 from your AWS credentials. This form also passes a session token and a workspace ID:

```bash
curl https://aws-external-anthropic.$AWS_REGION.api.aws/v1/user_profiles/eligibility_lists/$ELIGIBILITY_LIST_ID/content \
    -H 'anthropic-version: 2026-10-21' \
    -H 'anthropic-beta: platform-efs-attestation-2026-11-05' \
    --aws-sigv4 "aws:amz:$AWS_REGION:aws-external-anthropic" \
    --user "$AWS_ACCESS_KEY_ID:$AWS_SECRET_ACCESS_KEY" \
    -H "x-amz-security-token: $AWS_SESSION_TOKEN" \
    -H "anthropic-workspace-id: $ANTHROPIC_AWS_WORKSPACE_ID"
```

**If you use Google Cloud (Anthropic managed),** the URL carries your project, and the bearer token comes from `gcloud`:

```bash
curl https://claude.googleapis.com/v1/projects/$ANTHROPIC_GOOGLE_CLOUD_PROJECT/locations/global/claudeOrganization/invoke/v1/user_profiles/eligibility_lists/$ELIGIBILITY_LIST_ID/content \
    -H 'anthropic-version: 2026-10-21' \
    -H 'anthropic-beta: platform-efs-attestation-2026-11-05' \
    -H "Authorization: Bearer $(gcloud auth application-default print-access-token)"
```

**Which headers can vary?** Apart from `anthropic-beta`, the endpoint accepts two optional string headers: `anthropic-version` and `anthropic-workspace-id`. All three forms above set `anthropic-version` to `2026-10-21`. Only the AWS form includes `anthropic-workspace-id`, while the direct and Google Cloud forms leave it out.